**Pre-launch checklist: shipping a streaming support agent with thinking on the Claude API**

Thinking is the reasoning that Claude produces before it replies. Confirm each item before release.

- [ ] **The model ID supports thinking.** Valid choices are `claude-opus-5-6`, `claude-opus-5-5`, `claude-opus-5`, `claude-opus-4-8`, `claude-opus-4-7`, `claude-opus-4-6`, `claude-opus-4-5-20251101`, `claude-sonnet-5-6`, `claude-sonnet-5-5`, `claude-sonnet-5`, `claude-sonnet-4-6`, `claude-haiku-5-5`, `claude-haiku-4-5-20251001`, `claude-fable-5-2`, `claude-fable-5-1`, `claude-fable-5`, `claude-mythos-5-2`, `claude-mythos-5-1`, `claude-mythos-5` and `claude-mythos-preview`.

- [ ] **Costs come from `usage`, not from the displayed text.** `usage.output_tokens` is the billed figure, and it covers the full thinking. Counting what appears on screen will not reproduce it.

- [ ] **Progress updates are attributed correctly.** They add their full length to `output_tokens` and contribute nothing to `thinking_tokens`. What remains after subtracting thinking can therefore include progress updates as well as the answer.

- [ ] **The stream handler reads the last `message_delta` event.** That event alone carries `output_tokens_details`, the object that holds `thinking_tokens`.

- [ ] **`max_tokens` leaves room for the answer.** Thinking and text share this one hard limit, so a tight value ends the reply early.

- [ ] **The tool loop has been considered as a whole.** Every request in the loop gets its own `max_tokens`, which means the parameter does not bound the full task. A task budget informs Claude of the tokens available to the agent loop, and it should be treated as pacing guidance because it is a target with no cap behind it.